**Location of the Claude Console Appearance setting**

The Appearance setting of the Claude Console sits on the general settings page, whose address is platform.claude.com/settings/general. A user logs in to their Console account before going there. On that page, Appearance is the place to change the Console's color mode by selecting System, Light, or Dark.